**The `cache_creation` object in usage results**

`cache_creation` is a nested object on each result of the messages usage report, served by the Admin API endpoint `usage_report/messages` from Anthropic. It holds cache creation tokens in two fields, `ephemeral_1h_input_tokens` and `ephemeral_5m_input_tokens`. The total number of cache creation tokens is the sum of both. In this Python fragment, `result` is one entry from a time bucket's `results` list:

```python
cache_creation = result.get("cache_creation", {})
cache_creation_tokens = cache_creation.get(
    "ephemeral_1h_input_tokens", 0
) + cache_creation.get("ephemeral_5m_input_tokens", 0)
```